**Q: I switched on DPoP in the MCP Inspector TUI's Auth tab, but my live connection didn't change and it was off again the next day. Bug?**

Both behaviors are by design. Pressing `x` on the Auth tab toggles **Use DPoP** for the selected server, which sender-constrains its tokens with DPoP (RFC 9449). The change applies on the next connect, so an existing connection isn't affected; press `d` to disconnect and `c` to reconnect.

The toggle lasts for the current session only, because the MCP Inspector TUI doesn't write it to the catalog, the file that lists your servers. Its starting value comes from the server entry's `oauth.dpop` setting, so edit that setting if you want new sessions to begin with DPoP enabled.